The Zoom Canvas listing on the Claude marketplace contains two groups of sharing-related tools. Its collaborator tools number three:

```
canvas_add_file_collaborators
canvas_list_file_collaborators
canvas_modify_file_collaborator_role
```

Its general access tools number two:

```
canvas_get_file_general_access_setting
canvas_modify_file_general_access_setting
```

According to the listing, Claude connected to Zoom Canvas can add collaborators and adjust sharing permissions, which are the subjects these five names refer to.